**I've just started using the regulatory-legal plugin from Anthropic's claude-for-legal repo. My understanding is that after comparing a regulation to our policies, it lays out options and leaves the choice of what to do next with me. Is that right?**

Yes, that's how it is meant to work. The plugin's policy-diff skill, which compares a regulatory change against your indexed policy library, instructs Claude to close its output with a next-steps decision tree, a set of possible follow-up actions. That tree is defined in the `## Outputs` section of the plugin's CLAUDE.md configuration. The skill puts the division of labor this way: "The tree is the output; the lawyer picks." Claude presents the branches, and the decision about which one to follow belongs to the lawyer.